Outside principals, Anthropic included, can be denied by a policy that your company never wrote. That happens when AWS manages the organization's policies, as it does for accounts created with **Sign up for AWS (new)**. The statement responsible is `DenyAnyoneOutsideMyOrgAndAWS`, found in the resource control policy `ManagedAccountResourceControlPolicy`. Hosting EFS customer-owned storage (Enterprise Frontier Safeguards, beta) in such an account means the step that adds an exception for Anthropic applies to you. AWS's page "Managed policies for your organization" should be read ahead of any attempt to edit it.